The `earnings-preview` command in the equity-research plugin of `anthropics/financial-services`, Anthropic's Claude for Financial Services repository, has a rule for choosing which company to analyze. When the user supplies a ticker, Claude is told to use it. When no ticker is given, Claude is told to ask the user which company is reporting. The command file states this in two sentences:

```markdown
If a ticker is provided, use it. Otherwise ask the user which company is reporting.
```